**Q: Can I limit a Claude Code self-hosted environment to just my team? I'd like to put team-only data on the runner host.**

Dispatch has no per-environment access control. Any member of your Anthropic organization can send a session to any of its environments. If an Owner routes Claude Tag channels to the environment, anyone admitted by the Claude Tag access setting can start channel sessions there too. By default that means anyone in the connected Slack workspace, with or without a Claude account. Treat each runner host as reachable for code execution by all of those people, and store on it only data and credentials they're all allowed to read. Self-hosted environments are in public beta on Team and Enterprise plans.